A long list of files in a Claude Managed Agents (beta) session needs no hand-written paging in Go. One `for` loop walks the list while the Anthropic Go SDK paginates. The loop condition advances to the next file, a second method reads it, and a third reveals afterwards whether listing failed. These are `Next()`, `Current()` and `Err()` on the iterator from `client.Beta.Files.ListAutoPaging`.

```go
files := client.Beta.Files.ListAutoPaging(ctx, anthropic.BetaFileListParams{
    ScopeID: anthropic.String(session.ID),
    Betas:   []anthropic.AnthropicBeta{anthropic.AnthropicBetaManagedAgents2026_04_01},
})
names := map[string]string{}
for files.Next() {
    f := files.Current()
    names[f.ID] = f.Filename
}
if err := files.Err(); err != nil {
    panic(err)
}
```